**Reaching Cowork sessions from web or mobile**

Opening a Cowork session on the web or on a mobile device, away from the desktop app, depends on a feature called remote sessions. Cowork is Claude's workspace for working across connected tools, and its home is the Claude Desktop app. Remote sessions extend it to those other two surfaces, and their availability should be checked against the Claude plan you are on.